**Something in my Neon app is broken and one of my queries is crawling. Can Claude help me dig into it if I add the Neon connector?**

The Neon connector's Claude marketplace listing names three abilities that fit this situation. For debugging, it can query logs from Serverless Functions and from Object Storage. For the performance problem, it can tune slow queries. When you need reference material, it can search the Neon docs. All three are driven by natural language commands in Claude. Tools on the listing with related names include `list_log_fields`, `explain_sql_statement`, `complete_query_tuning` and `get_doc_resource`. Review and authorize any action before it executes, as the listing advises.